The Pennylane connector for Claude, a read-only link to the Pennylane accounting platform, lists 24 tools. Sixteen of them have names beginning with "get":

```
get_changelog
get_company
get_context
get_customer
get_customer_invoice
get_entry
get_financial_report
get_journal
get_ledger_account
get_product
get_supplier
get_supplier_invoice
get_supplier_payment
get_tax_returns
get_transaction
get_vat_returns
```

The other eight tools in the listing have names that begin with "list".